**My check compares the ranges I sent with the ranges Claude's IP allowlist API returned, position by position, and it fails. Was my update half applied?**

No. A write through this beta Admin API feature (header `anthropic-beta: admin-ip-allowlist-2026-10-22`) saves all of its changes or none of them. Your mismatch most likely comes from ordering, since the response sorts ranges as text. Send `["198.51.100.0/24", "203.0.113.0/24", "2001:db8::/48"]` and you get back:

```json
"ip_ranges": ["198.51.100.0/24", "2001:db8::/48", "203.0.113.0/24"]
```

The IPv6 range lands between the two IPv4 ranges. Ignore order in your comparison. The response also carries the list's new `ip_ranges_version`, which differs from the one you sent. Each range in the request must be written in the allowlist's entry format.